# Worked example: collecting twelve settings with MCP elicitation in Claude

A developer's remote Model Context Protocol (MCP) server, on specification version 2026-07-28, has a tool that books a meeting room and needs twelve details from the person. It uses elicitation, the MCP feature for asking through a form or link during a tool call.

**First draft.** The tool spends 40 seconds gathering room data, then asks one question per `input_required` result and waits for each answer.

**Counting rounds.** A round consists of one `input_required` result plus the call that answers it, so twelve separate questions take twelve rounds. A Claude chat conversation calls for no more than nine rounds in one tool call, and beyond that the call can fail.

**Counting seconds.** In Claude Code on the web, the plan is 60 seconds from the start of the tool call for all of its requests together. After 40 seconds of setup, 20 remain for twelve questions. In chat, some conversations also time the whole call from its start, and the server has no means of telling which limit applies.

**Second draft.** The tool sends a single form with twelve fields at the beginning of the call and gathers room data after the answer arrives.

| | First draft | Second draft |
| - | - | - |
| Rounds | 12 | 1 |
| Seconds spent before asking | 40 | Close to 0 |

Eight rounds remain available in chat for follow-ups, such as offering another room when the first is taken.

**State lifetime.** Claude can wait longer than the planning figures, so the server keeps accepting the answer and its `requestState` for at least four minutes after sending the form. If `cancel` comes back, the tool returns an ordinary result stating that the form wasn't answered.